**Q: Using Claude Code. Do I have to clone a repo and copy folders around to get the skill for building MCP Apps?**

No. Claude Code can install the MCP Apps skill directly with two commands, entered in this order:

```
/plugin marketplace add modelcontextprotocol/ext-apps
/plugin install mcp-apps@modelcontextprotocol-ext-apps
```

The first command adds the `modelcontextprotocol/ext-apps` marketplace, and the second installs `mcp-apps` from it. The skill you get is named `create-mcp-app`, a folder of instructions and resources that teaches the agent to scaffold MCP Apps, which are interactive UI applications for the Model Context Protocol. Cloning the repository and copying the folder by hand still works as an alternative. To check the result, ask Claude Code "What skills do you have access to?"